**Funny situation: a law firm bought our Claude-based drafting tool, and now every paralegal has a login. My cofounder wants to mint a user profile at each login's creation, plus one for our own test scripts. Sound right?**

No on both counts. A Claude Platform user profile represents one end customer, and here the end customer is the firm. The firm gets a single profile however many people work there, and you send that profile's `uprof_` ID on every Claude API request you make for anyone at the firm. Your test scripts are your own usage, and your own usage doesn't need a user profile at all.